While reviewing a Claude Code policy she inherited, Fatima, a new administrator at an architecture firm, spots a block list for MCP servers with nothing in it. She wonders whether the empty brackets shut everything off.

They have no effect. `deniedMcpServers` blocks no servers when it is unset, the default, and blocks none when it is an empty array `[]`. Only a populated list acts, and it blocks the servers that match its entries. This differs from `allowedMcpServers`, where `[]` allows no servers apart from those that skip the allowlist check.

To block one remote host, Fatima adds an entry:

```json
{
  "deniedMcpServers": [
    { "serverUrl": "https://mcp.example.com/*" }
  ]
}
```

A `serverCommand` entry works for stdio servers, but it blocks only the exact command listed, so the same server still loads under a different command.